`IChatMsgInfo::GetThreadID()` supplies the thread ID needed to reply to a chat thread in the Zoom Windows Meeting SDK, where `IChatMsgInfo` is the chat message object. That ID is placed on the reply with `SetThreadId(const zchar_t*)`, a method of the message builder `IChatMsgInfoBuilder`. The partner-built Zoom plugin's chat example lists obtaining the ID this way among its common pitfalls, and its threaded reply sample sets it like this:

```cpp
builder->SetContent(message);
builder->SetReceiver(0);
builder->SetMessageType(SDKChatMessageType_To_All);
builder->SetThreadId(threadId);  // Reply to existing thread
```